**Q: prefix_diff.py mentions that it compared from a compaction block and didn't flag older messages. Bug?**

That mirrors the Claude API. For preserved thinking, which validates replayed thinking blocks against their conversation on Claude Fable 5.1/5.2, Mythos 5.1/5.2, Opus 5.5+, Sonnet 5.5+ and Haiku 5.5, the check on `messages` restarts at the last threshold compaction block. Messages earlier than that block fall outside the comparison, and the script tells you when it began from such a block. This concerns the API's own threshold compaction, which never counts as an edit. Client-side compaction, where your code rewrites earlier turns between requests, is an edit and can cost you the reasoning after it.